Mei-Ling, an operations analyst at a manufacturer, sets up requests in a graphical HTTP testing tool. She has pasted in the address for listing what a Claude Tag Bundle holds, and now faces an empty table of header names and values with no idea what to type.

That address belongs to the Claude API's beta Get Bundle Plugins endpoint, `GET /v1/organizations/claude_tag/bundles/{bundle_id}/plugins`, which returns a Bundle's Plugin identifiers. The reference example for it sends three headers:

```
anthropic-version: 2026-10-21
anthropic-beta: experimental-claude-tag-2026-10-21
Authorization: Bearer $ANTHROPIC_API_KEY
```

The beta value is `experimental-claude-tag-2026-10-21`, paired with version `2026-10-21`. The API key goes in the `Authorization` header after the word `Bearer`. Mei-Ling adds these three rows and substitutes her real key for `$ANTHROPIC_API_KEY`.